Holding context well across long, complex projects is one quality that Anthropic credited to Claude Opus 5.5 in December 2026. The company also described that model at the time as its strongest daily driver for knowledge work and for computer use. Claude Opus 5.5 is the default model behind the standalone app that picks up work tasks without being asked, Claude Duet.